Gumroad's customer support team does more than answer queries since the company adopted Claude, according to Anthropic's case study. CEO Sahil Lavingia explained: "Our customer support team uses Claude to triage and often fix issues, reducing the load on our engineering team." As a result, support staff at the e-commerce platform can take on tasks that previously required an engineer to step in.